Priya runs operations at a small logistics firm, and she pastes the same two paragraphs about her role and her current accounts at the top of every task she gives Claude Cowork. She wants that background to follow her around without the pasting.

Claude Cowork reliably carries context from task to task when that context is set up deliberately, and there are two ways to do it. Global instructions are a standing brief that applies to every Cowork session, so the paragraph about Priya's role and preferences belongs there. Projects are workspaces for a stream of work, and Claude automatically builds memory from the conversations held inside them, so each account suits a project. Most people start with global instructions and add projects as recurring work surfaces. Priya can write her brief in Settings today and create a project once an account keeps coming back.